**Deciding the installation setting for plugins that do not exist yet**

A plugin that joins an organization's marketplace next month already has an organization-wide installation value waiting for it. Until the plugin is given its own setting, its `organization_installation_preference` shows the marketplace default. In the Claude Enterprise Plugins API that default is the field `default_installation_preference`. To choose it, send `POST /v1/organizations/plugin_marketplaces/{marketplace_id}` with a `write:plugins` key and read the returned marketplace. Synchronized and `manual` marketplaces both qualify as long as the organization owns them. Personal marketplaces belonging to members are refused with `403`.